Aisha, a web developer, has read the main guide of the `pdf` skill in the research-agent demo of anthropics/claude-agent-sdk-demos and found its examples written in Python and shell commands. Her project is in JavaScript, and one of her PDF scripts is also failing. She wants to know where to look next.

The answer to both is the skill's reference.md file. The main guide, SKILL.md, covers essential operations and sends readers to reference.md for three things: advanced pypdfium2 usage, JavaScript libraries (pdf-lib), and troubleshooting guides. Aisha opens reference.md for the pdf-lib material and for help diagnosing her broken script. Form filling is routed elsewhere: for that task the skill points to forms.md instead.